`GET /v1/organizations/analytics/projects`, in the Claude Enterprise Analytics API, lists claude.ai projects in the new projects experience that had activity during the period you request. Classic projects have their own operation in the same API, Get Chat Project Usage, which lists those with chat activity in the requested period. Both need the Analytics API turned on and the `read:analytics` scope, and both give the ID as `project_id`, which can then be used with the beta project tag endpoints.